A Claude Desktop user who wanted to define the timing of a local routine in the Code tab with an expression of their own gained that ability on 2026-06-25. The version was v1.15962.0, and the change was listed under Code. The scheduling feature that it added was support for custom cron expressions.